A backend developer likes letting Claude Code work through tasks on her laptop, but two things make her uneasy: the agent touching folders unrelated to the project, and the agent reaching out over the network. Her current safeguard is a polite instruction typed at the start of each session.

Sandboxing in Claude Code matches both concerns. It provides filesystem isolation and network isolation, and it does so at the OS level, meaning the level of the operating system. That covers the files and the connections she worries about with something other than a written request. In Claude Academy's AI-native SDLC playbook, sandboxing is one of the controls a platform team sets up, listed after permissions and before hooks in rough rollout order. She can ask her platform team to include it in their Claude Code rollout.